**Q: For the claude-tag-plugins CLA, "control" needs a majority stake, over 50%. Yes?**

No. Exactly half is enough, and shares are only one of three tests. The claude-tag-plugins Individual Contributor License Agreement (CLA) v2.2 defines "control" as any one of the following:

1. The power, direct or indirect, to cause the direction or management of an entity, whether by contract or otherwise.
2. Ownership of fifty percent (50%) or more of the outstanding shares.
3. Beneficial ownership of the entity.

The definition matters because the agreement treats a contributing legal entity, and all entities that control it, are controlled by it, or are under common control with it, as a single Contributor.